Async tools change what a Claude Managed Agents agent does during a tool call: it goes on working and answering messages while the call runs. An approval that is pending holds only the call it applies to. The general recommendation is to turn the feature on, with two points in mind. Async tools can add cost, and they can be switched off where they do not fit.